Cell type labels reach an scvi-tools model through the `labels_key` argument, which names the column that holds them, for example `"cell_type"`. The model registered this way is scANVI. In the data preparation reference of the scvi-tools skill in Anthropic's Bio-Research plugin, the label column is passed together with the raw counts layer and the batch column:

```python
scvi.model.SCANVI.setup_anndata(adata, layer="counts", batch_key="batch", labels_key="cell_type")
```